**New to MCP: what is a "Server Card", and can I treat it as the truth about a server?**

A Server Card is a static JSON document that describes a remote Model Context Protocol (MCP) server in enough detail to connect to it before any protocol exchange has taken place. It is defined in SEP-2127 under the identifier `io.modelcontextprotocol/server-card`, and it is served with the media type `application/mcp-server-card+json`.

Don't treat it as authoritative, though. A card is advisory: whenever it says one thing and the live connection says another, the live value wins. If a card lists one version and the connected server reports a different one, the server's answer is what counts. The MCP Inspector web client follows this rule when it shows a card beside a live connection.